A Windows administrator notices that Claude Code ran a `.ps1` script on a default install, and he suspects that it changed the computer's script policy. It did not. Claude Code spawns PowerShell with `-ExecutionPolicy Bypass` at process scope only, which lets `.ps1` scripts and module imports work on default Windows installs while the machine's own policy stays as it was.

On machines managed through Group Policy, enterprise rules still hold, because a process-scope bypass does not override `MachinePolicy` or `UserPolicy`. If the administrator would rather have Claude Code follow the execution policy that is effective on the machine, he sets this variable:

```
CLAUDE_CODE_POWERSHELL_RESPECT_EXECUTION_POLICY=1
```

Claude Code then respects that effective policy instead of using the bypass.